**Q: Account-wide call records in Zoom Phone: which endpoint?**

There are two, one for call history and one for call logs. GET `/phone/call_history` (`accountCallHistory`) gets the account's call history, and GET `/phone/call_logs` (`accountCallLogs`) gets the account's call logs. Both belong to the Call Logs tag of the Zoom Phone API, so the tag covers call history endpoints as well as call log endpoints despite its name. The Phone API reference in the Zoom plugin, a partner-built Claude plugin in Anthropic's knowledge-work-plugins repository, counts 15 operations in that tag. Each path is appended to the base URL `https://api.zoom.us/v2`.